**Using structured outputs on Claude Mythos 5.1: how do I keep the prompt cache warm over 20-minute gaps?**

*I've heard the cheap trick is re-sending the request with `max_tokens: 0`.*

That keep-alive isn't available for your request. On Claude Fable 5.2, Claude Fable 5.1, Claude Mythos 5.2 and Claude Mythos 5.1, `max_tokens: 0` is rejected together with structured outputs (`output_config.format`), and also inside a Message Batches request. Unlike streaming, which you can switch off for one call, these requests can't be reshaped into a keep-alive.

To bridge gaps of 5-60 minutes in either case, use the 1-hour TTL (time to live), whose writes cost 2× base input price:

```json
"cache_control": {"type": "ephemeral", "ttl": "1h"}
```